Version 1.0.0 of Anthropic's TypeScript Bedrock SDK, published as `@anthropic-ai/bedrock-sdk`, came out on 2026-10-21. It added support for the new API version 2026-10-21, whose name matches the release date. The release notes list this addition both as a feature and as a breaking change, so moving from a 0.x release to 1.0.0 crosses a breaking boundary.